ICP MCP, according to its Claude marketplace listing, supports four kinds of work directly from a conversation with Claude: discovering Internet Computer (ICP) apps and their services, querying app data, making authorized updates, and creating and deploying new ICP apps. Two limits apply. An existing app must explicitly enable agent access, and financial transactions are unsupported.